At a research institute, every scientist has a personal credential for the inference provider, and the administrators adjust settings most weeks. The admin planning the Claude Desktop rollout has counted the per-group profiles she would need and stopped at forty.

A bootstrap server is the better fit for this deployment of Claude Desktop on third-party (3P). It is an HTTPS endpoint that the organization operates and that returns each user's configuration at sign-in, while devices hold only a minimal profile with bootstrap keys such as `bootstrapUrl`.

This model suits an organization when per-user credentials or frequently changing settings would make per-group profiles unwieldy, which describes the institute on both counts. It also suits an organization that doesn't use MDM (mobile device management) at all. Where one configuration or a few group-scoped profiles cover the fleet, an MDM profile fits instead.